Ten separate research tasks may all call for an identical setup: one model, one system prompt, and a shared collection of tools, MCP servers and skills. That setup does not have to be redefined for each task. It is created once, and the ten sessions (running instances that each handle a task) all reference it by ID. Claude Managed Agents, Anthropic's beta harness, calls this reusable definition the agent.